The `web_fetch_tool_result` block in a Claude Messages API stream carries what the web fetch tool retrieved. Its `tool_use_id` equals the `id` of the `server_tool_use` block that made the call. Its `content` is a `web_fetch_result` object with the fetched `url` and a nested `document`. For a text page the block looks like this:

```json
{
  "type": "web_fetch_tool_result",
  "tool_use_id": "srvtoolu_xyz789",
  "content": {
    "type": "web_fetch_result",
    "url": "https://example.com/article",
    "content": {
      "type": "document",
      "source": {"type": "text", "media_type": "text/plain", "data": "Article content..."}
    }
  }
}
```